`shape.has_table` is the python-pptx property that the pitch-deck skill's PowerPoint XML Reference (anthropics/financial-services) uses to verify tables. The reference requires a check after any table is created, confirming that it is an actual table object and not text with separators. Its code loops over a slide's shapes and prints the row and column counts of each table it finds:

```python
for shape in slide.shapes:
    if shape.has_table:
        print(f"✓ Found table: {len(shape.table.rows)} rows, {len(shape.table.columns)} columns")
```